**Pep talks pasted into every request**

Nadia, a QA lead, keeps a snippet that she appends to each Claude Code request: keep going, loop until done, don't be lazy. She wonders whether her overnight test-repair run needs an even sterner version.

It doesn't. Current Claude models usually continue through an agreed task without being told, so the snippet can go. Giving Claude a check to pass, such as a failing test that must turn green, is a different thing and still worth doing.

If a run she is watching stops short, Nadia says `continue`. For the overnight run that nobody watches, Claude Code offers two mechanisms that can send Claude back to work: the `/goal` command, or a `Stop` hook. A hook is a configured instruction that Claude Code applies itself instead of leaving it to the model.